# Worked Example: Engineering Employees Ordered by Salary

This example comes from the Claude Cookbook guide "Text to SQL with Claude" (September 23, 2024), a Python notebook that uses the Anthropic SDK and sets `MODEL_NAME = "claude-sonnet-5-5"`. The SQLite test database has an `employees` table (`id`, `name`, `age`, `department_id`, `salary`, `hire_date`) and a `departments` table (`id`, `name`, `location`).

**The question.** "What are the names and hire dates of employees in the Engineering department, ordered by their salary?"

**The instruction.** The prompt uses chain-of-thought prompting, meaning that the model writes out its steps before answering. Its last two sentences are: "Within <thought_process> tags, explain your thought process for creating the SQL query. Then, within <sql> tags, provide your output SQL query."

**The response.** In the guide's recorded run, Claude planned to join `employees` and `departments`, match `employees.department_id` with `departments.id`, filter on the Engineering department, select names and hire dates, and sort with `ORDER BY`. It then wrote:

```sql
SELECT e.name, e.hire_date
FROM employees e
JOIN departments d ON e.department_id = d.id
WHERE d.name = 'Engineering'
ORDER BY e.salary;
```

**The extraction.** Because the reasoning and the query each have their own tags, plain string splitting separates them. Here `generate_sql` is the notebook's helper that returns Claude's response to a prompt, and `run_sql` is its helper that executes a query:

```python
result = generate_sql(prompt)
thought_process = result.split("<thought_process>")[1].split("</thought_process>")[0].strip()
sql = result.split("<sql>")[1].split("</sql>")[0].strip()
query_result = run_sql(sql)
```

The database receives only `sql`, while the thought process is printed for the reader. The query returned 20 rows with the columns `name` and `hire_date`.